Get participant identifier code is a Zoom Conference Room Connector (CRC) API. The Zoom plugin for Claude, kept at `partner-built/zoom-plugin` in anthropics/knowledge-work-plugins, includes in its oauth skill a list of classic OAuth scopes drawn from developers.zoom.us/docs/integrations/oauth-scopes/. In that list this API is the only one attached to the scope described as "View and manage CRC configuration", whose name is `crc:read:admin`.